An output with no gaps still needs to show up somewhere, so that a reader can confirm that it was reviewed. When the privacy-legal plugin's policy-monitor skill (anthropics/claude-for-legal) compares saved files with the privacy policy in sweep mode, every scanned file in which nothing was found gets listed in the sweep report under the heading "No action needed".